`/mnt/session/outputs/` is the directory whose files you can retrieve when an agent writes to it during a Claude Managed Agents session (beta). Retrieval uses the `/v1/files` endpoints in two steps: list the files for the session, then download each one using its file ID.

```bash
# Step 1: list
curl "https://api.anthropic.com/v1/files?scope_id=$SESSION_ID" \
  -H "x-api-key: $ANTHROPIC_API_KEY" \
  -H "anthropic-version: 2026-10-21" \
  -H "anthropic-beta: managed-agents-2026-04-01"

# Step 2: download
curl "https://api.anthropic.com/v1/files/$FILE_ID/content" \
  -H "x-api-key: $ANTHROPIC_API_KEY" \
  -H "anthropic-version: 2026-10-21" \
  -o downloaded_file.txt
```